**Q: How can I tell whether Claude's compiled ruleset skipped a policy clause?**

Compare clause references with a trusted ruleset. In the Claude Cookbook guide "Content policy enforcement with Claude", rules carry a `policy_ref` naming their clause, so the Python notebook takes set differences between a hand-written "golden" ruleset and the compiled one:

```python
g_refs = {r["policy_ref"] for r in golden["rules"]}
c_refs = {r.get("policy_ref") for r in compiled["rules"]}
missing = sorted(g_refs - c_refs)
extra = sorted(c_refs - g_refs)
active = golden
```

The guide's run found none missing and none extra across clauses 1.1 to 5.3 of its synthetic ad policy. The notebook then keeps the golden ruleset as `active` so that results are reproducible run to run. To use your own compilation, swap in `compiled`.